Two colleagues share an office at a research institute. One analyzes sequencing data on a computer all day, and the other is a chemist. The chemist has watched her neighbor use an AI research tool and asks whether it was made only for people who study living systems.

The tool is Claude Science, Anthropic's agentic research app, and the answer has two parts. It is built first for computational and dry-lab biologists, meaning those whose work happens at the computer, so her neighbor is the primary audience. The starter catalog also skews to biology. According to Anthropic, however, the core of the product extends to chemistry, neuroscience, and ML (machine learning) research. The chemist falls within that reach, though she should expect the catalog she starts with to lean toward biological work.